**Q: How does a skill built from one example avoid being stuck on that example's details?**

The `build-agent` skill in Anthropic's Small Business plugin handles this by having Claude sort each part of the task into one of three categories:

- **Fixed** covers the sequence, the sources, the output format and the rules.
- **Varies** covers dates, names, amounts, which file and which customer.
- **Judgment** covers the parts where the owner decides, and these become approval gates, points where the new skill asks the owner before continuing.

The reason given is that a skill which hardcodes one occasion's specifics works only for that occasion. In the skill's words, "A skill that hardcodes last Tuesday's specifics only works on last Tuesday."